Dmitri is scripting firewall rules for Claude apps gateway, the private endpoint through which Claude Code sessions reach Amazon Bedrock. He has started pasting IP ranges into every rule and wonders which address to use for the load balancer and the containers.

Anthropic's AWS example needs an address range only once. The load balancer rule takes `--cidr` with the corporate range. The gateway and database rules take `--source-group`, pointing at the previous security group in the chain:

```bash
aws ec2 authorize-security-group-ingress --group-id "$ALB_SG" \
  --protocol tcp --port 443 --cidr <your-corporate-cidr>
aws ec2 authorize-security-group-ingress --group-id "$GW_SG" \
  --protocol tcp --port 8080 --source-group "$ALB_SG"
aws ec2 authorize-security-group-ingress --group-id "$DB_SG" \
  --protocol tcp --port 5432 --source-group "$GW_SG"
```

The three variables hold the group IDs for the load balancer, the gateway and Postgres. On the EKS track, `$ALB_SG` and `$GW_SG` go unused. The setup is a working example to adapt, not a supported production deployment.